**Troubleshooting: a Python tool function gives Claude nothing to correct after a bad call**

**Symptom.** Claude calls one of your tool functions (the Python functions it uses to fetch extra information) with a missing or empty argument. The function either carries on with the bad value or fails with a message that doesn't identify the problem.

**What to check first.** Look at whether the function validates its inputs. A tool function for Claude should always verify that required parameters are present and valid, and it should do so ahead of its real work.

**What to check next.** Read the error text. Claude sees the exact message when a call fails, and that feedback is what allows it to adjust its approach and try again with corrected parameters.

**Fix.** Follow the pattern of the `get_weather` example in the Claude Academy course on Claude with Google Cloud's Vertex AI. That function raises a `ValueError` when the location is empty. Otherwise it calls a weather API and returns JSON. In outline:

```python
def get_weather(location):
    if not location:
        raise ValueError("Location cannot be empty")
    # Call a weather API and return its JSON here
```

The check sits above the API call, so an empty location never reaches the weather API. The message states which parameter is wrong and why.

**What to expect afterward.** Given an error like "Location cannot be empty", Claude might retry the call with a proper location value. A retry is a possibility rather than a guarantee.